Lena is writing strict validation schemas for the conversation records her team replays to Claude. One stored block describes a switch between two models, and she needs to know which fields matter.

That is the `fallback` block, echoed back from a prior response in a beta Messages API request (`POST /v1/messages`). It has `type: "fallback"` plus `from` and `to` objects, each identifying one hop of the fallback transition by `model`:

```json
{
  "type": "fallback",
  "from": {"model": "<model as returned>"},
  "to": {"model": "<model as returned>"},
  "trigger": null
}
```

The `trigger` field is optional. It holds the response block's `trigger`, echoed verbatim, and the server accepts and ignores it. Any object or `null` is allowed, so Lena's schema requires `type`, `from` and `to` but treats `trigger` as a loosely typed optional value.